**How do I invoke client-letter? Arguments?**

The `client-letter` skill, which drafts routine client correspondence in the legal-clinic plugin of anthropics/claude-for-legal, accepts one of three arguments: `appointment`, `doc-request` or `update`. Its argument hint reads `[appointment | doc-request | update]`. These correspond to the routine letter types it covers: an appointment confirmation, a document request and a brief status note to a client. Prefix the skill with the plugin name and add the type you need. For an appointment confirmation:

```
/legal-clinic:client-letter appointment
```

For a letter asking the client to send documents:

```
/legal-clinic:client-letter doc-request
```